# Worked Example: Shortlisting Zoom Video SDK Repositories for One Project

Suppose a team is building a telehealth web app on Next.js with custom video, and wants its recordings to end up in S3. Zoom's official Video SDK repositories at github.com/zoom, as catalogued by the Zoom plugin in Anthropic's knowledge-work-plugins repository, supply a candidate for each requirement.

The team begins with the package. Custom video points to `videosdk-web`, the Video SDK's NPM package. For a first look, `videosdk-web-helloworld` is a minimal hello world, `videosdk-web-sample` is the Web Video SDK sample, and `videosdk-workshop` is a workshop project.

The use case has a direct match in `VideoSDK-Web-Telehealth`, a telehealth starter kit. The framework also has one, since `videosdk-nextjs-quickstart` covers Next.js integration. Had the team chosen Vue with Nuxt, `videosdk-vue-nuxt-quickstart` would take its place, and an Electron build would call for `videosdk-electron-sample`.

Next comes the interface. A prebuilt video chat UI, the UI Toolkit, is in `videosdk-zoom-ui-toolkit-web`. Samples show it in React (`videosdk-zoom-ui-toolkit-react-sample`), vanilla JavaScript (`videosdk-zoom-ui-toolkit-javascript-sample`), Angular (`videosdk-zoom-ui-toolkit-angular-sample`) and Vue.js (`videosdk-zoom-ui-toolkit-vuejs-sample`).

The recording requirement leads to `videosdk-s3-cloud-recordings`, which auto-uploads recordings to S3. If the team instead needed raw data captured on headless Linux, the match would be `videosdk-linux-raw-recording-sample`. The similar-looking `meetingsdk-headless-linux-sample` stays off the shortlist, because that headless Linux bot with Docker belongs to the Meeting SDK.